How many conversations break, how early do they break, and did the test even replay thinking? Answering those questions comes before fixing anything in a harness that uses preserved thinking on the Claude API, where Claude Mythos 5.1 and similar models invalidate thinking blocks that follow an edit to earlier history. Causes are afterward ordered by how many turns of reasoning each costs. The three answers (break share, first-break turn distribution and replayed-thinking coverage of the slice) form the baseline.